# How to write a `confirm` callback for the browser toolset

This procedure adds human approval to `browser_toolset_20260801`, the browser toolset in the Anthropic Python SDK. Its member tools are the individual browser actions, and `confirm` is the option that the SDK asks before every one of them. If you leave it unset, nothing is asked.

**1. Choose the members to gate.** A person should approve `javascript_exec` and `file_upload` on every site. On sites where purchases, messages or accepting terms can happen, add clicks, `type`, `key` and `form_input`. The callback sees the member, its input and the tab's URL, but it cannot see what a click does.

**2. Let the other members through.** Only `True` approves a call, and any other answer refuses it. A callback that falls off its end and returns `None` therefore blocks the action, so return `True` for every member you don't gate.

**3. Show exactly what will run.** Present the member, the page and the input with every invisible character escaped, in `tab_url` as well. The model may be relaying page content, and what the approver reads must be what runs. `json.dumps` escapes every non-ASCII and control character.

```py
import json
from anthropic.tools.browser import BetaConfirmContext

def confirm(context: BetaConfirmContext) -> bool:
    if context.member not in {"javascript_exec", "file_upload"}:
        return True
    page = json.dumps(context.tab_url) if context.tab_url else "an unknown page"
    return ask_user(f"Allow {context.member} on {page}?\n{json.dumps(context.input.to_dict(), indent=2)}")
```

`ask_user` stands for your own way of asking a person. This version gates only the two members that need approval everywhere, so extend the condition for the sites from step 1.

**4. Word the refusal if needed.** Raise `ToolError`, imported from `anthropic.tools`, to refuse with a message of your choosing.

**5. Pass the callback** to your driver as `confirm=confirm`. The members `javascript_exec` and `file_upload` cannot be enabled without it.